# How to get a Cardputer-Adv through the FLASH stage of m5-onboard

The m5-onboard skill, from Anthropic's cwc-makers plugin, needs one manual step to flash UIFlow 2.0 onto a native-USB ESP32-S3 board (Cardputer, Cardputer-Adv or CoreS3). The chip must be in download mode, meaning its ROM bootloader is running, and it has no DTR/RTS bridge for software to trigger that. Only the buttons can hold GPIO0 low across a reset pulse. According to the skill, `esptool --before default_reset` and pyserial's DTR/RTS are no-ops here because the pins aren't wired to EN, and adding them hides the real prompt.

On the Cardputer-Adv, BtnG0 and BtnRST are small, flush-mounted buttons on the back, often easiest to press with a fingernail. When `onboard.py:_wait_for_download_port` prompts you:

1. Press and hold BtnG0.
2. Briefly press BtnRST, and release it first.
3. Keep BtnG0 down for about 1 more second.
4. Release BtnG0. The screen should be fully dark.

A reboot into UIFlow means BtnG0 came up too early. Try again with a longer hold.

While the flash runs, leave the cable in. `Lost connection, retrying` can appear intermittently during the erase, and esptool recovers. If the `watchdog-reset` teardown fails afterwards, `flash.py` treats that as non-fatal provided esptool's stdout showed `Hash of data verified`. `onboard.py` then falls back to `flash.native_reset()` and, if needed, coaches a manual RESET.

Should the device be unplugged anyway, its internal flash is left inconsistent. The mask ROM is in silicon, survives as long as the USB PHY is intact, and is usually reachable with BtnG0 alone or the full sequence. Re-run `m5-onboard go`, which is idempotent and re-enters download mode, re-flashes and re-pushes the apps.